Maintaining three separate instruction folders feels untidy to the developer of a pest control franchise's Claude-based sales helper. Over a weekend she folds them into one and asks to swap it into production on Monday.

The folders are Agent Skills (directories with a `SKILL.md` file plus any bundled files), and tidiness is not the test for merging them. Evaluation results are. A broader Skill such as `sales-operations` should replace `formatting-sales-reports`, `querying-pipeline-data` and `updating-crm-records` only when its own evaluations confirm performance equivalent to the individual Skills it replaces.

So the swap waits. She evaluates the consolidated Skill and compares its results with those of the three narrow ones. Equivalent performance clears the merge. If `sales-operations` falls short, the three narrow Skills stay in place.